**`The block is bound to a different conversation`: cause, recovery, prevention**

`The block is bound to a different conversation` is part of a Claude API request-time error on models with preserved thinking. It appears when a thinking block is sent back after the system prompt, the tools, or a message before that block has been changed. Recovery consists of dropping the invalid thinking blocks, which lets the conversation continue. Prevention consists of appending updates instead of editing what was already sent.